The Sumo Logic plugin for Claude lists 20 tools in the Claude marketplace. Nineteen of them are grouped under six prefixes: `alerts` has two tools, `dashboards` four, `discovery` three, `insights` five, `log-search` one and `rules` four. The remaining tool, `x_amz_bedrock_agentcore_search`, carries none of these six prefixes.